**One switch for the primary thread, subagents and workflow runs**

A single setting makes tool calls asynchronous across a Claude Managed Agents (beta) session: the primary thread, its subagents and the threads of workflow runs are all covered. The decision belongs in the session-creation request, since there is no way to change it later. The setting is `async_tools`, given the value `{"type": "enabled"}`. Java and PHP developers write it as `asyncTools`, while C# and Go developers write `AsyncTools`.